**Which versioning rules govern updates to the Anthropic PHP SDK?**

Anyone deciding how to accept updates of Anthropic's PHP library for the Claude API needs to know how its releases are numbered and what counts as breaking. One classification is worth remembering: when the non-runtime PHPDoc type definitions get better, the package labels that change non-breaking. The scheme behind the release numbers is SemVer, the semantic versioning convention.